Some founders need their Claude Managed Agent to set off an action inside their own product. The launch-your-agent skill handles that need during agent creation by adding a `tools[]` entry with `type: custom`, and the result of the action is passed back using an event named `user.custom_tool_result`. The official example the skill names for this pattern is CMA_gate_human_in_the_loop, and the primitive itself is known as a custom tool.